**Choosing a workflow when subtasks do not depend on each other**

When one prompt applies to several inputs and no result feeds into another, the LLM calls can run concurrently. Stakeholder analysis has this shape: the write-up for investors does not wait on the write-up for suppliers. The Claude Cookbook's "Basic workflows" notebook, published December 19, 2024, names this pattern parallelization and demonstrates it in sample Python that is not meant for production. It differs from the same notebook's prompt-chaining workflow, in which each sequential step builds on previous results.